When several engineers use Claude Code on one codebase, they benefit from giving Claude one shared set of instructions, and from having edits to those instructions reviewed like code. Both come from putting the instructions under version control. The practice is to commit the context file Claude reads each session, CLAUDE.md, to Git, placing it at the repo root.